A unit test at a museum audio-guide company expects to find a key holding an empty value after a museum's qualified status is cleared on the Claude API, and the assertion keeps failing. The test is looking for the wrong thing.

When a platform removes a zero data retention (ZDR) eligibility mark by setting `efs_edc_20261119` to `null` on a user profile, the update response drops the key entirely. Its absence from `policy_attestations` is the confirmation. In Python:

```python
client = anthropic.Anthropic()

profile = client.beta.user_profiles.update(
    "uprof_011CZkZCu8hGbp5mYRQgUmz9",
    policy_attestations={"efs_edc_20261119": None},
    betas=["platform-efs-attestation-2026-11-05"],
)

print(profile.policy_attestations)
```

The printed value no longer shows `efs_edc_20261119`, so the test should check that the key is gone. A missing key says nothing about routing: the company has to stop sending the museum's requests with ZDR before making this beta call.